**Claude gift subscriptions: purchase status**

A Claude gift subscription is a Claude plan that one person buys for someone else to redeem. At present, Claude gift subscriptions cannot be purchased. Anthropic has not announced when buying will reopen and has no date to share yet. Anyone planning to give Claude as a present therefore has no way to buy one now and no published timeline to plan around.